**Q: I assumed the StockPilot agent builds its weekly inventory report by calling a tool for each product and then stitching the results together. Is that how the weekly-report skill wants it done?**

No, the skill rules that out. The weekly-report skill in Anthropic's StockPilot workshop (anthropics/cwc-workshops) tells Claude to produce the report by "writing one Python script via code execution." That single script loads the CSV files once, computes everything the report needs and prints the result as markdown. On calling a tool for each SKU, meaning each individual product code, the instruction is explicit: "Do not make per-SKU tool calls."